The MBE, or Multistate Bar Examination, is the multiple-choice portion of the traditional UBE, according to a terminology note in the bar-prep-questions skill of Anthropic's claude-for-legal law-student plugin. The same note says the NextGen Bar Exam replaces the MBE with its own integrated question sets, which combine multiple-choice and short-answer items. The term "MBE" therefore belongs to the traditional UBE in the skill's usage.